An oral-history project has interview transcripts that run for hours, and its cleanup service lets Claude open them to fix speaker labels. The service was built some time ago on an earlier version of Claude's file-editing tool. Its maintainer now wants a cap on how much of a transcript gets passed along in one look.

The setting for this is `max_characters`, an optional parameter in the text editor tool's definition that controls truncation when large files are viewed. It has a version condition: it is compatible only with `text_editor_20250728` and later. Earlier versions of the tool are not compatible with it, so the maintainer has to update `type` along with adding the limit:

```json
{
  "type": "text_editor_20250728",
  "name": "str_replace_based_edit_tool",
  "max_characters": 10000
}
```

The service's own code then shortens file contents to that length whenever it runs a `view` command.